Code is arriving faster than a quality assurance manager's three senior reviewers can read it, because AI agents now write much of it. He does not want to drop human checks, and he cannot have people read everything with equal care.

Anthropic's 2026 Agentic Coding Trends Report addresses this in the second of its four priorities for 2026: scaling human-agent oversight, that is, people's supervision of the agents that write code. The method it names is AI-automated review systems that focus human attention where it matters most. People remain in the review process, and the automated systems direct where their effort goes. This fits the report's wider position that humans are still reviewing the code and that effective use of AI requires active supervision and validation, especially in high-stakes work.